**Tracking and browsing shipments from Claude**

For tracking a shipment there is a tool called `track_shipment`, and for browsing shipments there is `browse_shipments`. Listed with them is `list_active_company_users`, whose name refers to a company's active users rather than to shipments. All three tools come with the Flexport plugin, which is published in the Claude marketplace at claude.com/marketplace/plugins/flexport.